**Q: Which extra terms does GPL v3 section 7 let me attach to material I add?**

The GNU GPL v3.0, reproduced in anthropics/skills' THIRD_PARTY_NOTICES.md for FFmpeg 7.0.2, lists six kinds, allowed if the added material's copyright holders authorize them:

- disclaiming warranty or limiting liability differently from sections 15 and 16;
- requiring preservation of specified reasonable legal notices or author attributions;
- prohibiting misrepresentation of origin, or requiring modified versions to be marked as different;
- limiting publicity use of licensors' or authors' names;
- declining to grant trademark rights for some trade names, trademarks or service marks;
- requiring anyone who conveys the material with contractual assumptions of liability to indemnify its licensors and authors for liability those assumptions directly impose on them.